`cleanupPeriodDays` is the Claude Code setting that controls how long session transcripts are kept. Transcripts are stored unencrypted and can contain secrets, so lowering the value shortens the time those secrets stay on disk. A companion setting, `desktopSessionCleanupPeriodDays`, puts an age limit on transcripts from the Code tab in Claude Desktop too; it has a version requirement, which you should check before relying on it. Permission rules add a further measure, since they can deny reads of credential files.